Hana is cautious about automated changes to the Workday app she looks after. She would like help from an AI agent, but she wants to watch what it is doing and have the chance to say no before a change she dislikes goes through.

The Workday Developer Agent plugin for Claude Code gives her that view. When Claude hands a task on a Workday Extend app to Workday's Developer Agent, the agent runs in the Developer Agent panel inside her IDE, which is VS Code or Cursor. In that panel she sees the live session as it happens. Each gated edit, meaning an edit held for her decision, waits for her to approve or reject it, and she makes that choice for every one. Claude then summarizes what changed, so Hana ends the task with an account of the result.